**Guzzle's `'timeout'` bounds an attempt, not the whole PHP call**

The `'timeout'` on the HTTP client of the Claude API PHP SDK ends one attempt at a request. It doesn't cap the total duration of the call, because the SDK retries an attempt that timed out. The first attempt plus the retries make `maxRetries` + 1 tries, so wall-clock time can reach the timeout × (`maxRetries` + 1), and backoff between attempts comes on top. With `new GuzzleClient(['timeout' => 5.0])` and the default of 2 retries, that is 5 × 3 = 15 seconds plus backoff.